**`ant apply` dropped a `claude-lock.json` next to my Claude Managed Agents files. Should I gitignore it? Or have my app read IDs from it at startup?**

Neither. The lockfile records the IDs of the resources `ant apply` created, and if it goes missing, the next `ant apply` creates duplicates. Keep it beside the agent and environment definition files and commit it with them.

Your running app shouldn't depend on it, though. Copy the IDs you need into the app's config or environment variables once: the agent, the environment, and for a scheduled agent the deployment. Entries are keyed by the path the plan printed, so an agent's ID sits at:

```
resources["./agents/<name>.md"].id
```